Property descriptions for a real-estate site are drafted by an agent, and the developer treats any trouble report from the session as fatal: the Rust worker leaves its loop and marks the listing as failed. It then never sees how the session actually ended.

On Claude Managed Agents (beta), a `SessionError` event is something to record, and it is the wrong place to stop. If the session really gives up, it follows with an idle or terminated event, and those are the events that should end the loop. The error arm only logs:

```rust
// Event is BetaManagedAgentsStreamSessionEvents
Event::SessionError(event) => eprintln!("Session error: {:?}", event.error),
Event::SessionStatusIdle(idle) => {
    if idle.stop_reason.kind() != "requires_action" {
        break;
    }
}
Event::SessionStatusTerminated(_) => break,
```

With no `break` in the first arm, the worker goes back to `stream.try_next()` and waits for the next event.